Before writing tickets for a help-page redesign, a product manager at a software company wants to know which actions the site's own buttons could trigger on the support chat. The team uses the Web Campaign SDK for Zoom Contact Center, a script that the page loads with an API key.

The Zoom plugin, a partner-built Claude plugin in the anthropics/knowledge-work-plugins GitHub repository, lists five methods for that SDK in its Contact Center web reference:

- `open`
- `close`
- `show`
- `hide`
- `endChat`

One condition applies to all five. In the lifecycle that the reference describes, calling methods is the third step, after loading the script and waiting for the `zoomCampaignSdk:ready` event. She puts the five method names in her tickets and notes that each call belongs after `zoomCampaignSdk:ready`.